**Q: I plan to put path and label identifiers together in one `access_policies` statement for the Claude Office add-in, covering uploads as well. That should work fine, shouldn't it?**

It has two problems. `file_path` gates only the open document; uploads have no path, so it never matches `uploaded_file`. Also, add-in versions released before `file_path` drop any statement that contains it. Keep `file_path` identifiers in their own statements so older versions still apply the label rules.

Path rules have other edge cases. A document with no path, whether unsaved or one Office can't report a path for, never matches a `deny` and is refused under an `allow` list. A document saved to a new location is judged by the new path once the pane regains focus.